Cognition is a software startup based in North America and a customer of Anthropic's Claude Platform. The company makes Devin, one of the first AI software engineers, which launched in early 2024. Devin has since become an established name in AI engineering and enterprise AI transformation, according to Anthropic's customer Q&A with the company. Cognition has deployed its AI engineers across enterprises that include Goldman Sachs, Mercedes-Benz, and the US Army.